`get_trial_details` is one of the tools offered by the clinical trials MCP server, a prerequisite of the clinical-trial-protocol-skill in Anthropic's anthropics/healthcare repository. It looks up one specific trial by its identifier, passed as `nct_id`, for example "NCT04267848". The tool returns comprehensive details on that trial, including eligibility criteria, outcomes, study design and contact information.